Claude Tag routines, the scheduled and run-once tasks Claude carries out in Slack, can continue after their creator has lost Slack access. The ones in channels go on as before, and the ones in one-to-one direct messages run until removal from the Claude organization. Anthropic's side also retains the person's direct-message conversations and notes, their words in channel transcripts, and the link to their Claude account. Claude stops answering only that person. All of this describes Slack account deactivation, which deletes nothing on the Claude side.